Staged rollout is how most Claude API errors reach `limited` cloud sandboxes in Claude Managed Agents (beta). Errors marked "already fails" apply now, and every other error arrives in stages beginning December 14, 2026. A restricted call, such as creating a session or adding a file to one, can therefore succeed from a sandbox today and fail later. Move such a call out of the sandbox even while it still works.